# Two codebases, one target: Claude Managed Agents and a hand-built loop on Claude Fable 5.2

A company has an agent in Claude Managed Agents and a separate service that calls the Messages API directly. Both move from Claude Opus 5.5 to `claude-fable-5-2`, and both use an advisor and fast mode. The work differs in two places and matches in one.

**Conversation history differs.** On Claude Fable 5.2, a `thinking` block is tied to the `system` prompt, `tools` and messages before it. Sending the block back after any of those changed fails the prefix check with a 400 error, and a retry of the same body doesn't help. The managed agent needs nothing here, and the same holds where Claude Code, claude.ai or the Claude Agent SDK manages history. The hand-built service assembles `messages` itself, so it keeps history append-only, fixes `system` and `tools` for the session, puts instruction and tool changes in mid-conversation system messages where the platform offers them, and trims context through server-side compaction or context editing.

**Fast mode differs.** The managed agent drops `speed: "fast"` from its `model` object. The Messages API service keeps `speed: "fast"` only if fast mode is listed for Claude Fable 5.2 on its platform or hosting option, and otherwise removes it. In Claude in Microsoft Foundry it would remove the setting and target a `claude-fable-5-2-fast` deployment. The `fast-mode-2026-02-01` beta header isn't required, and sending it on the Claude API still works.

**The advisor matches.** With the advisor tool, which is in beta, a Claude Opus 5.5 executor accepts several advisors, including Claude Opus 5.5 and Claude Fable 5.1. A Claude Fable 5.2 executor takes only Claude Fable 5.2 or Claude Mythos 5.2 and returns a 400 error for any other. Both codebases set the advisor's `model` to `claude-fable-5-2` or `claude-mythos-5-2`.